**Stream error events in the Anthropic SDKs**

An error event in a Claude API stream is an error that arrives inside the stream itself. Its HTTP status is either the stream's 200 or missing. As a result, it never matches a status-specific class, such as Python's `RateLimitError`, or an error code's class, such as `anthropic.EnforcedSpendLimitReachedError`. Distinguish these events by the error's `type` (C#: `Type`; Go: `Type()`; Java: `type()`; PHP: `getType()`; Rust: `error_type()`).